**0.4283, 0.6592 and 0.7367: a RAG baseline**

Across 100 questions, about 43% of retrieved chunks were correct (average precision 0.4283) and about 66% of the correct chunks were found (average recall 0.6592). Average mean reciprocal rank, which rewards placing the first correct chunk near the top, was 0.7367. These figures describe one recorded run that used Claude 3 Haiku for generation and Claude 3.5 Sonnet as judge; absolute values can shift when newer models are used. They belong to the Basic RAG retriever in the Claude Cookbook's retrieval augmented generation guide, published July 2, 2024.